**Q: Where does the Terraform agent data source show default tool settings, as opposed to the settings for individual tools?**

Both sit under `tools.agent_toolset_20260401`. In the `anthropic_beta_agent` data source of the Anthropic Terraform provider (public beta), which retrieves a Claude Managed Agents agent, that nested object has two read-only attributes. The first, `configs`, is an Attributes List whose nested schema is organized by tool name, such as `bash` or `read`. The second, `default_config`, is of type Attributes rather than a list, and is described as "Resolved default configuration for agent tools." So the defaults are at `tools.agent_toolset_20260401.default_config`, and the per-tool entries are at `tools.agent_toolset_20260401.configs`.